Around a streaming loop in a sports-recap generator, someone wrapped a hand-written watchdog timer that aborts when Claude's text stops arriving. A teammate wonders whether the client's ordinary time limit already covers that case. The Anthropic C# SDK treats these as two separate settings.

`Timeout` is the request timeout. `StreamIdleTimeout` is the one that matches the watchdog: it limits how long a stream that has already started may go without data before it fails. Its default is 5 minutes, so silence protection exists without any extra code. The limit can be changed on the `AnthropicClient` or in `WithOptions`, the method that applies modified settings to a call.

To remove the idle limit altogether, assign `Timeout.InfiniteTimeSpan`:

```csharp
using System.Threading;
using Anthropic;

AnthropicClient client = new() { StreamIdleTimeout = Timeout.InfiniteTimeSpan };
```